**Resuming an interrupted Claude reply in the middle of a conversation**

Picture a networking app in which a user has exchanged several messages with Claude, and the newest streamed reply breaks off. Sending just the latest question and the saved text would leave out the rest of the chat. The app has to send the previous turns too, in the `messages` argument of the new Messages API request. Claude 4.6 and later models support resuming this way, and only for text.